A portfolio manager spots an interesting round on the weekly slide and wants to jump straight to the full record of that transaction.

The deals table produced by the funding-digest skill in the S&P Global plugin ends with a Deal Link column. Each cell holds clickable text, "View →", that links to Capital IQ at this address:

```
https://www.capitaliq.spglobal.com/web/client?#offering/capitalOfferingProfile?id=<transaction_id>
```

The placeholder `<transaction_id>` is replaced with the `transaction_id` value returned by the `get_rounds_of_funding_from_identifiers` tool. Each deal thus links back to its own Capital IQ profile for quick drill-down. The skill's later Link QA step verifies that these URLs are correctly formatted with the right transaction IDs.